Amara finished a retail-inventory exercise and handed it to a colleague to facilitate. The colleague wrote back with three questions: what is the story, what should people type, and what are they supposed to change? He also couldn't find the exercise among the others.

Her exercise is a breakout in anthropics/agent-sdk-workshop, the Python Claude Agent SDK workshop repo, in which attendees assemble pre-built tools and sub-agents for a use case. The last two steps of adding one answer her colleague. First, the breakout's own README covers three things: the scenario, test prompts, and "what to tinker with". After that, the breakout is added to the table in `02-breakouts/README.md`.

Amara writes up the inventory scenario, lists prompts for attendees to try, notes which choices are worth tinkering with, and then adds a row for her breakout to that table.